When `claude-haiku-5-5` answers a request, it thinks adaptively unless instructed not to, and that thinking counts against the same `max_tokens` cap as the visible reply. A client therefore has to leave room for the two together. The Ruby client in the Model Context Protocol (MCP) client tutorial allows 10000 tokens for this reason, through `MAX_TOKENS = 10000`. Alongside it, the model is chosen by `ANTHROPIC_MODEL = "claude-haiku-5-5"`, and the limit of ten tool-use turns is `MAX_TOOL_TURNS = 10`.